What does a request get from Claude Mythos Preview when it says nothing about thinking? It gets adaptive mode, the default that the Claude API applies for this model when `thinking` is absent. Silence does not turn thinking off, and neither can `"disabled"`, which returns a 400 error because the model always thinks. A developer who wants extended thinking has to ask for it explicitly, with two fields in the `thinking` object: `budget_tokens`, and a `type` of `"enabled"`.